**Q: My understanding is that for an established, steady business, Anthropic's dcf-model skill shortens the forecast and uses a lower cost of capital. Is that right?**

Yes. For mature or stable companies, the dcf-model skill in Anthropic's financial-services GitHub repository recommends a shorter projection period of 3-5 years and a lower weighted average cost of capital (WACC) of 7-9%. The skill builds discounted cash flow (DCF) models, and its guidance for this type of company has three more parts: modest growth rates of GDP +1-3%, stable margins, and a focus on cash generation and capital allocation. By comparison, its figures for high-growth technology companies are 7-10 years of projections and a WACC of 12-15%.